**Where fund finance begins with Claude**

Anthropic's guide "The AI investment firm" treats fund finance and treasury as part of the back office, and it recommends two good places to start using Claude in fund finance. One is the month-end close. The other is a shadow net asset value (NAV) calculation, meaning a NAV that is worked out separately and then checked against the figure produced by the fund's administrator.

The guide gives two reasons why this work fits a particular set of tools: it follows set rules in Excel, and it gets audited. On those grounds the guide says fund finance suits Claude for Excel, alongside the rest of the Claude for M365 suite, with fund-administration skills.

The month-end close shows how a skill enters the work. The finance team takes its month-end checklist and saves it as a skill. Claude then works through the checklist, drawing on the firm's books or shadow books and on the extracts that come from the administrator. From these inputs it prepares six kinds of output: accruals, roll-forwards, allocations, draft journal entries, variance commentary, and the close report. All of them are prepared for the finance team to review.

The outcome that the guide states for fund finance and treasury has three parts. The close takes less time, the team can run shadow calculations every period, and auditors can trace each figure to its source.